Planning a lab-notes assistant, a Go developer lists four abilities for Claude: looking things up online, running calculations, issuing shell commands and changing text files. The estimate depends on how many of them need handler code in the app.

Claude Platform offers all four as Anthropic-defined tools, and they fall into two groups. Web search and code execution are server-executed. Bash and text editor are client-executed: Claude emits a `tool_use` block, the content block that requests a tool call, and the application must handle it locally.

So the estimate covers handlers for bash and text editor. In the Anthropic Go SDK, the app finds those calls as `anthropic.ToolUseBlock` variants via `block.AsAny()`, carries out the work, builds each answer with `anthropic.NewToolResultBlock(id, content, isError)` and sends the answers back inside `anthropic.NewUserMessage(blocks...)`.